A museum archivist is preparing an exhibition catalog from a jumble of material: curators' notes in `.md`, an object inventory in `.csv`, old loan records in `.xml` and a small Python script that formats captions. She has begun pasting everything into one giant text file, assuming an agent needs a single format.

That conversion is unnecessary with Claude Managed Agents, which is in beta under the header `managed-agents-2026-04-01`. An agent there can work with any file type mounted in its session's sandbox. Source code (`.py`, `.js`, `.ts`, `.go`, `.rs` and others), data files (`.csv`, `.json`, `.xml`, `.yaml`), documents (`.txt`, `.md`), archives and binary files are all covered.

She uploads each original through the Files API and lists it in the `resources` array when creating the session, up to 500 files per session. Sessions on Amazon Bedrock get their files without the Files API.